For three weeks, a marketing operations manager kept a campaign-brief plugin hidden from colleagues while he uploaded one rough draft after another. Now the final build is ready, and he assumes that releasing it will show people only that polished build.

In a Claude Team or Enterprise organization marketplace, an installation preference covers the whole plugin, not a single version. "Not available" hides the plugin entirely, which suits staging. Once an admin changes it from "Not available" to another setting, or gives more groups access on an Enterprise plan, the members who gain access can open the earlier versions too, including the drafts added while it was hidden. If those drafts hold something that members shouldn't open, deleting the plugin and uploading the finished one again is the way to remove it, after which its access has to be set again.